A bicycle manufacturer's webmaster is about to post a bulky owner's manual online. She wants the PDF prepared for viewing on the web, and she would also like to strip out whatever the file carries but does not use. The pdf skill's REFERENCE.md in Anthropic's anthropics/skills repository lists one command for each goal, both using the command-line tool qpdf.

To optimize a PDF for the web, it lists linearizing, which prepares the file for streaming:

```bash
qpdf --linearize input.pdf optimized.pdf
```

To remove unused objects and compress the file, it lists:

```bash
qpdf --optimize-level=all input.pdf compressed.pdf
```

Each command names the input file first and a new output file second: `optimized.pdf` for the linearized version and `compressed.pdf` for the compressed one. REFERENCE.md groups both with qpdf's optimization and repair commands.